**Q: Quick check: does turning on `inference_geo` knock a Claude API workload out of ZDR eligibility?**

Data residency, the Claude Platform feature that `inference_geo` belongs to, is eligible for zero data retention (ZDR). The feature itself is therefore not what would rule a workload out.

The eligibility has one qualification: restrictions apply to the models that Anthropic designates as Covered Models. Before assuming that ZDR holds for a given request, find out whether the model you call is a Covered Model and which restrictions come with that.

Data residency is about location. Inference geo sets where the model runs, and workspace geo sets where data is stored at rest and where endpoint processing happens.